# Field guide to the `bundle_repositories` object in the Claude Tag API

Both the retrieve call and the update call for a Claude Tag Bundle's GitHub repositories answer with the same JSON shape. The Claude Tag API is in beta and limited to Claude Enterprise organizations.

```json
{
  "type": "bundle_repositories",
  "bundle_id": "capp_011CZkZjLP1cWxj5EtMmdgbq",
  "repositories": ["acme-labs/*", "acme/api"],
  "read_only_repositories": ["acme/docs"]
}
```

| Field | Meaning |
|---|---|
| `type` | The value `"bundle_repositories"` |
| `bundle_id` | The ID of the Bundle |
| `repositories` | The write access list |
| `read_only_repositories` | The read-only list |

Despite its general name, `repositories` holds only the write access list. Since write access includes reading, Claude can both read and write `acme/api` through this Bundle, while `acme/docs` is granted for reading alone.

The entry `acme-labs/*` has the `owner/*` form. It stands for every repository that Claude's GitHub App reaches in the `acme-labs` GitHub organization, and it extends to repositories the app reaches later. Counting entries therefore does not tell you how many repositories the Bundle covers.

One request is enough to get both lists. This Python SDK code passes the Bundle's ID and prints each list:

```python
client = anthropic.Anthropic()

result = client.beta.organization.claude_tag.bundles.repositories.retrieve(
    "capp_011CZkZjLP1cWxj5EtMmdgbq"
)

for repository in result.repositories:
    print("write:", repository)

for repository in result.read_only_repositories:
    print("read-only:", repository)
```

For the response above, the first loop prints `acme-labs/*` and `acme/api`, and the second prints `acme/docs`.